A theatre company runs a programme-notes drafter alongside many unrelated services, all identified by SPIRE in the trust domain `prod.example.com`. The developer must decide which of them may call the Claude API.

In Workload Identity Federation, that choice lives in the federation rule's `subject_prefix`, which Anthropic matches against the SPIFFE ID in the workload's token. It can be set at three widths:

- `spiffe://prod.example.com/ns/inference/sa/worker`, a full SPIFFE ID with no trailing `*`, matches one workload.
- `spiffe://prod.example.com/ns/inference/*` matches every workload registered under that namespace.
- `spiffe://prod.example.com/*` matches every workload in the trust domain.

The narrowest scope that fits the use case is the one to pick. With only the drafter needing Claude, the developer enters its full SPIFFE ID. The namespace form suits a case where every workload under that path should map to the same Anthropic service account.